**Q: I administer Google Workspace for my company. I assume I can roll out the Claude add-on to just a few groups instead of everyone. Correct?**

Correct. Admins have two choices of scope when deploying the Claude for Google Workspace add-on: the whole domain, or selected groups. Either way, the deployment is done from the Google Admin console. You could, for example, deploy it to one or two groups and leave the rest of the domain out. The add-on, announced by Anthropic in public beta on October 6, 2026 for all paid Claude plans, opens Claude in a sidebar within Google Docs, Sheets, and Slides.